An organization that wants to manage its Bundles through code, for example to update their instructions or attach them to Slack channels, must be a Claude Enterprise organization, because no other kind has access. The interface for this work is still in beta and is called the Claude Tag API. Its beta header value is `experimental-claude-tag-2026-10-21`.